**Decision guide: does your secret fit a `bearer` or a `basic` credential?**

In the Claude Tag API, a beta for Claude Enterprise organizations, you add a secret to a Bundle as a credential whose `auth` object has a `type`. The service that Claude calls determines which type you need. This guide helps you check that what the service issued fits the matching type. The type can't change later; switching means deleting the credential and adding another.

**The service expects one or more headers.** Use `bearer`, whose secret is a `headers` list.

- The list needs 1 to 16 entries, so an empty list is refused, and so is a seventeenth header.
- A header's `name` can be up to 128 bytes.
- A header's `value` can be up to 8,192 bytes.

**The service gave you a login and a password.** Use `basic`.

- `username` must be between 1 and 512 bytes, which rules out an empty string.
- `password` has a ceiling of 8,192 bytes, the same as a header value.

**Either way, check where the credential applies.** `allowed_hosts` names the hosts that get it and takes 1 to 100 entries. `path_prefixes` optionally narrows it to certain paths, with room for 8 entries of up to 128 bytes each. If you have nine paths, look for a prefix that several of them share, keeping in mind that a shorter prefix matches more requests.

**If a value doesn't fit.** Breaking any of these limits returns `400`, and the response has no error code. When the API refuses any field of a new credential, it stores nothing.